Users of an icon designer stare at a spinner while Claude Opus 5.6 describes an idea and then passes SVG markup to a saving tool. The developer would like both parts to appear as they are produced. The Anthropic Python SDK's `client.messages.stream(...)` helper yields an event for each: `"text"` events carry prose in `event.text`, and `"input_json"` events carry tool-input fragments in `event.partial_json`.

```python
with client.messages.stream(
    model="claude-opus-5-6",
    max_tokens=64000,
    tools=tools,
    messages=messages,
) as stream:
    for event in stream:
        if event.type == "text":
            print(event.text, end="", flush=True)
        elif event.type == "input_json":
            print(event.partial_json, end="", flush=True)
```

`flush=True` shows each piece right away. The markup fragments arrive immediately when the tool definition sets `"eager_input_streaming": True`. That setting also turns off server-side validation of the tool's input, so the app must validate the input before saving anything.